**How to clear a Claude Code slash command for release**

The command-development skill in the plugin-dev plugin (GitHub repository anthropics/claude-plugins-official) provides a six-category checklist to complete before releasing a slash command.

1. **Structure.** Confirm the file location, the .md extension, valid YAML frontmatter (if present) and correct Markdown syntax.
2. **Functionality.** The command should appear in `/help`, have a clear description and execute without errors. Arguments, file references and bash execution (if used) should work.
3. **Edge Cases.** Try missing and invalid arguments, non-existent files, special characters and long inputs.
4. **Integration.** Check the command with other commands, with hooks and MCP (if applicable), and check state management.
5. **Quality.** Look for acceptable performance, no security issues, helpful error messages, well-formatted output and complete documentation.
6. **Distribution.** Have others test it, incorporate their feedback, update the README and provide examples.

For step 6, recruit beta testers and give them the skill's template guide. They score three scenarios from 1-5: basic usage for clarity, use with arguments for usefulness, and an invalid-input case for its error message. They also say whether the command was easy to understand, whether its output met expectations, what they would change and whether they would use it regularly.

Seven best practices from the same testing guide span the whole cycle. During development, test early and often, automate validation with scripts, and cover edge cases as well as the happy path. Get feedback from others before wide release, and document test scenarios for regression testing. Once the command is out, monitor it in production and iterate on real usage data.